Several people in a plant-and-microbe lab share one server, and the lab manager doesn't want a single sequencing analysis to take all of its processors and memory. She asks how to put a ceiling on the job. The nextflow-development skill, part of the bio-research plugin in Anthropic's knowledge-work-plugins repository, shows resource limits for an nf-core pipeline run in Step 5. They are optional, to be used if needed:

```bash
--max_cpus 8 --max_memory '32.GB' --max_time '24.h'
```

The three flags cap CPUs, memory and time. In the skill's example, the limits are 8 CPUs, 32 GB of memory and 24 hours. The memory and time values are quoted and written with a dot before the unit, as `'32.GB'` and `'24.h'`. She would add the flags to the `nextflow run nf-core/<pipeline>` command that launches the analysis.